**Our approval queue fills with Claude Managed Agents calls marked "ask". How can we tell the ones we requested from the ones the server punted on?**

Every top-level `evaluated_permission: "ask"` means the same thing operationally: the tool call is paused for your approval, which you give with a `user.tool_confirmation` event. The reason for the pause is in the event's `evaluation` object, which takes one of two shapes:

```json
{ "type": "always_ask" }
{ "type": "auto", "evaluated_permission": { "type": "ask", "reason_code": "indeterminate" } }
```

The first shape means that the tool's resolved policy is `always_ask`, so the pause follows from your configuration. The second means that the tool is on the `auto` policy, where the server evaluates each call, and that the server reached no determination on this one.